# How to build a registered Google Cloud bucket with Terraform

This procedure is for customer-owned storage in Enterprise Frontier Safeguards (beta), which keeps a workspace's Sealed Safety Data in your own Google Cloud Storage bucket. It picks up after you have registered the bucket with the Admin API. The file that creates the bucket comes from the Claude Console.

1. Open the Data retention page in the Claude Console and select **Organization** at the top. Confirm that you're in the Anthropic organization that registered the bucket.
2. Click **Finish setup** next to your bucket.
3. Choose **Terraform**, type your project's ID, and save `customer-bucket-setup-gcs.tf` into an empty folder.
4. Run these commands from that folder. The dialog shows both `terraform` commands with your own values in place of these examples.

```bash
gcloud auth login
gcloud auth application-default login
gcloud services enable storage.googleapis.com --project acme-claude-storage
gcloud services enable cloudkms.googleapis.com --project acme-claude-storage
gcloud services enable iam.googleapis.com --project acme-claude-storage

terraform init
terraform apply \
  -var "project_id=acme-claude-storage" \
  -var "project_number=123456789012" \
  -var "organization_id=8a3f2c1e-5b7d-4e9a-a1c6-2f4e8d0b7c35" \
  -var "bucket_name=acme-claude-retention" \
  -var "region=us-east5"
```

5. Read the plan before responding to `Enter a value:`. For a first apply, type `yes` only when you see `Plan: 42 to add, 0 to change, 0 to destroy.` With any other plan, type `no`, download the file again over the old copy, and rerun `terraform init` and `terraform apply`. A plan that still differs is a case for your Anthropic account team.
6. Give the grants 10 minutes to take effect. Then activate the bucket with the Admin API. In a Console-based setup, the matching step is to click **Test setup** and wait for **Ready**.